"I sent it to you yesterday," says Mei, a finance lead, but her teammate reports that Claude isn't doing anything the month-end plugin should do. The teammate does see it in their list of plugins.

Most likely the plugin is still off. Many Claude plugins given to people with **Share** stay turned off until the recipient turns them on, and the rule depends on the plan:

* **Team plan**: anything shared arrives turned off.
* **Enterprise plan**: a plugin arrives turned off when it has more than one skill, or when it has commands, agents, hooks, or connectors.

Anything that reaches a person only through a user group also stays off. Mei's company is on Team, so even a very simple plugin waits for the recipient. Her teammate opens the plugin from their list and turns it on.